**We host shared schemas at a URL. Can Claude structured outputs point to them?**
*All our services reference one central `money` definition, and I'd hate to copy it.*

You'll need a copy inside the schema you send. Structured outputs, which make Claude's response conform to your JSON Schema, reject an external `$ref` such as `'$ref': 'http://...'` with a 400 error. Internal reuse is supported through `$ref`, `$defs` and `definitions`, so the definition only has to appear once:

```json
{
  "type": "object",
  "properties": {
    "tax": { "$ref": "#/$defs/money" },
    "total": { "$ref": "#/$defs/money" }
  },
  "required": ["tax", "total"],
  "additionalProperties": false,
  "$defs": { "money": { "type": "number" } }
}
```

A definition that refers back to itself is recursive and also returns a 400. Rules and limits differ in places on Claude 5.5 and earlier models.